After executing a browser toolset member call requested through the Claude API's beta Messages endpoint (POST `/v1/messages`), the caller can report which tabs are open, which one is active, and whether tabs were opened or downloads changed state. The model never reads those fields in raw form, because the server turns them into model-visible text. This report is the `browser_state` block, placed in `tool_result` content. It does not belong on an error result or on a result for any other kind of tool call, and one per `tool_result` is the limit.